Someone looking for Anthropic's talk on shipping agents sooner can watch "How to get to production faster with Claude Managed Agents," by Jess Yan and Lance Martin. For agents that learn on their own, there is Mahesh Murag's "Memory and dreaming for self-learning agents." Also recorded were Dickson Tsai's "What's new in Claude Code," Lucas Gonzalez's "The expanding toolkit," and Boris Cherny and Jarred Sumner coding live. All five sessions come from the May 6, 2026 event Code with Claude San Francisco.